**Lists in `pptxgenjs`**

Lists in `pptxgenjs` follow three rules in Anthropic's `pptx` skill (anthropics/skills on GitHub). Each item gets `bullet: true` and never a literal `•`, which renders double bullets. Every array item except the last gets `breakLine: true`. Bulleted paragraphs are spaced with `paraSpaceAfter` and not with `lineSpacing`, which creates huge gaps. An item other than the last therefore carries these two options:

```js
bullet: true, breakLine: true
```